The network administrator at a museum hands a developer a folder holding several certificates and a key file. The developer's collections-database containers need to trust the museum's traffic-inspecting proxy, and he wonders whether to copy in the whole folder.

For MCP tunnel images in Claude Enterprise, only one item belongs in the build: the network team's copy of the forward proxy's root certificate authority (CA) certificate. The developer starts with an empty directory and saves that certificate there in PEM format under the name `forward-proxy-ca.crt`. The file must include no private key and no other CA.

The name matters because the Dockerfile, created in the same directory, copies the file with this line:

```dockerfile
COPY --chmod=644 forward-proxy-ca.crt /etc/ssl/certs/forward-proxy-ca.crt
```

He then builds only the images, `tunnel-gateway` or `tunnel-client` or both, that his inspection choice needs.